**Q: I've shipped plenty of LLM backends, but not on the Claude API. What should I design for so prompt caching keeps working?**

Start from how the cache matches. Claude's prompt caching compares the prefix, the leading part of the request, and any byte that changes there invalidates everything after it. Three design habits follow from that.

First, freeze the system prompt so that its text is the same on every call. Second, send your tools in a deterministic order. Third, decide deliberately where volatile content goes, because a change invalidates whatever comes behind it.

In Python code, look out for `datetime.now()` or a UUID in the system prompt, unsorted `json.dumps()` output, and a tool set that varies between requests. Each of these can break caching silently, leaving `response.usage.cache_read_input_tokens` at zero.